**Q: Org-wide rule for human review on new workspaces. Possible?**

Yes, with a workspace policy. Set one on your organization's Data retention page on Claude Platform (platform.claude.com/data-controls/retention), and it enforces your Anthropic Human Review settings across new workspaces. Anthropic Human Review is the arrangement in which a small, specialized Anthropic team can review what automated safety monitoring finds, and by default it's on for new workspaces that use Anthropic-managed storage.

The policy is about workspaces created going forward. To configure the setting for one particular workspace, an Organization Admin uses that same Data retention page, and the change can take up to 2 hours to apply.